**Q: Our router receives aliases as well as dated model IDs. Can the Claude Rate Limits API tell me which bucket each string draws from, or must I maintain that mapping by hand?**

The API gives you the mapping. Entries whose `group.type` is `model_group` hold one set of limits shared by several model versions, and their `models` list names every model ID and alias that counts against it. Build the lookup with the Anthropic Python SDK:

```python
client = anthropic.Anthropic()

group_for = {}
for entry in client.organization.rate_limits.list():
    for model in entry.models or []:
        group_for[model] = entry.group.id
```

The `or []` matters: groups that aren't model groups, such as the Message Batches API group, have `models` set to `null`. They also have no `display_name`. Refresh the map periodically, since Anthropic can move a model between groups.